**Q: After updating Claude Code, Grep turned up files I'm fairly sure used to be hidden by ignore files. I suspect that's intentional rather than a bug. Is it?**

Your suspicion matches a deliberate change. Claude Code 2.1.334 changed the Grep tool to apply fewer ignore files in some sessions. As a result, Grep can show files that those ignore files used to hide. The change affects some sessions rather than all of them, so you may see the extra files in one session and not in another.